After finishing a tutorial on pulling names and links out of documents, a graduate student in history wonders how good the output really is. Reading a few results by eye tells him little, and he wants numbers checked against answers that a person wrote by hand.

The Knowledge Graph Extraction Evaluation in Anthropic's claude-cookbooks repository provides that check. It scores two things, entity extraction and relation extraction, against a hand-labeled gold set. A gold set is a file of reference answers, and this one is stored at `capabilities/knowledge_graph/data/sample_triples.json`.

For each of the two tasks, the evaluation reports precision, recall and F1, written as P/R/F1. Because entities and relations are scored separately, the student can tell whether the extractor is weaker at finding the named things or at finding the links between them.